No single request can hold the source code that a shipping-container tracker's new owners inherited, and their first attempt, truncating files until things fit, hid most of the code from review. A chain of Claude Managed Agents sessions handles this size of job.

Anthropic's internal defect-search benchmark used that layout for about 22 million tokens of Python package source, more than one context window. The corpus was divided into 201 parts. A model working alone got one session per part, and each session received the findings gathered so far. Every configuration then closed with one extra session, run without subagents, that assembled the findings.

The new owners can follow the same three steps: cut the code into parts, start a session for each part with the running list of findings, and finish with a session that merges them.